**Squares and accents that turn into "?"**

Élodie supports a translation agency's Windows laptops. Her script prints a budget bar and accented French text above the message box in Claude Desktop on third-party (3P), but users see "�" and "?" instead.

That text is the status line, printed by the program set in `sessionStatusLine` (version 4.4212.0 or later). A Windows script must print UTF-8, or characters outside ASCII can show that way.

In a `.ps1` script, set UTF-8 output in the first statement and save the file as UTF-8 with BOM (byte order mark):

```powershell
[Console]::OutputEncoding = New-Object Text.UTF8Encoding $false
```

In a `.cmd` or `.bat` script, put the `chcp` line right after `@echo off` and save the file as UTF-8 without BOM:

```bat
@echo off
chcp 65001 >nul
```

The two script types need opposite BOM settings, so Élodie checks how each file was saved.